A colon and a space mean different things in an Anthropic CLI command. The colon nests a subresource under its resource, while the space that follows introduces the action to perform. Reading the line below this way, the beta `sessions` resource has the subresource `events`, and `list` is what gets done to it.

```sh
ant beta:sessions:events list --session-id session_01...
```

Written generally, with the subresource optional, the form is `ant <resource>[:<subresource>] <action> [flags]`.